Eight optional arguments and a single required one make up the configurable part of a workspace with beta arguments in the Anthropic Terraform provider (public beta). To label it, set `tags`, a map of string keys and values in which no key may start with `anthropic`. To choose how it appears in the Anthropic Console, set `display_color` to a hex color code such as `"#6C5BB9"`. The other optional arguments are `betas`, `data_residency`, `deletion_protection`, `external_key_id`, `inference_data_privacy` and `user_profile_id`. Only `name` must be given on the `anthropic_beta_workspace` resource.